`organization_ids[]` is a filter on the Compliance API Activity Feed, and it has no power to bring copied activities to a key for the parent organization. Copies are the per-organization records of sign-ins, sign-outs, and some setting changes. A request made with a parent organization key never returns them, with the filter or without it. The original activities are read by leaving the filter out:

```bash
curl --fail-with-body -sS \
  "https://api.anthropic.com/v1/compliance/activities?limit=1" \
  -H "x-api-key: $ANTHROPIC_COMPLIANCE_ACCESS_KEY" \
  -H "anthropic-version: 2026-10-21"
```